**Composer's first design compared with its later architecture**

Composer is the Claude-powered agent through which users of Vapi, an enterprise voice agent platform, configure agents in natural language. It began as a prototype that CEO Jordan Dearsley built in one evening on the Claude Agent SDK. The SDK cut down the agent-loop and context-management code Vapi had to write, which Dearsley said "let us reach a level of agentic reliability earlier than we would have otherwise." A team of five engineers under Dev Seth, Manager, Product Engineering, reached general availability 2.5 months after that prototype, and scaling to production meant solving an architectural problem.

| Aspect | Before | After |
|---|---|---|
| Structure | One giant system prompt with tools bolted on, in Seth's description | Modular: runtime router, shared chat kernel, pluggable UI shell |
| Frontend code to add Composer to a new product surface | Around 700 lines | Around 30 lines |

Seth put a number on the original problem. The system prompt was consuming more than 50 percent of the context window before a single user message arrived.

Tool definitions are also handled sparingly in the design that Claude's case study of Vapi describes. Composer runs on more than 10 skills and a catalog of 100+ tools, but Claude does not load every definition upfront. It reaches the catalog through tool search, which means that only the tools relevant to the current turn flow into context.

The division of labor is explicit. Claude supplies the intelligence layer. Vapi's engineers built the rest, including the architecture, the observability and the fallback logic between the direct Anthropic API and Amazon Bedrock.